A sewing-pattern library runs a nightly check that needs only to confirm who a subscriber is, without their name or address. The developer hesitates to ask for less, fearing that the fuller details would then be lost for good.

Signing in with Claude (a Beta Service) lets a refresh send a narrower `scope`, containing only scopes that the person approved. If the subscriber approved `openid email profile offline_access`, the nightly token request can narrow it:

```
grant_type=refresh_token
refresh_token=<current refresh token>
scope=openid offline_access
```

Narrowing isn't permanent. When the account page needs the name and address again, the library leaves `scope` out of the refresh. The response then covers every approved scope that's still on for the app, even after an earlier narrower refresh.